**Anthropic's guidance on processing personal data**

Anthropic encourages its users not to use its products and services to process personal data. The guidance appears in Anthropic's explanation of model training for commercial products, such as Claude for Work and the Anthropic API, as one of the steps taken to minimize the privacy impact on individuals. It is worded as encouragement, and it sits beside Anthropic's own practices, including due diligence on licensed data and not accessing password-protected pages.